**Top agent use cases outside engineering, per Anthropic's 2026 report?**

The 2026 State of AI Agents Report named two among the highest-impact uses beyond engineering: data analysis and report generation, at 60%, and internal process automation, at 48%. It also gave a forward-looking figure, with 56% of organizations planning to implement AI agents for research and reporting over the next year. All three numbers come from the survey that Anthropic and the research firm Material conducted in late 2025. The 60% and 48% concern impact, while the 56% describes plans that respondents held at the time.